**Can a script reorder Claude Tag domain rules?**

Giving one allow or block rule its own place in the order of precedence isn't possible through the Claude Tag API (beta, for Claude Enterprise organizations only). Some domain entries in a Bundle do sit somewhere other than their usual place, because of a setting that the API can neither write nor display. Entries of that kind come back with `read_only` set to `true`, so updating or deleting them returns `400` with `domain_read_only`. The setting responsible is the entry's own priority.